**What `/scaffold-commerce-agent` builds and how it begins**

The commerce-builder plugin for Claude Code, kept in the GitHub repository anthropics/commerce-agents, includes a command named `/scaffold-commerce-agent`. It interviews the user about their stack, plays the resulting plan back, and then scaffolds a shopping agent, a merchant agent, or both on the repository's reference packages. The command suits a shopping or merchant agent, assistant, or chatbot that is just being started. An agent that is already running belongs to a different command, `/review-commerce-agent`.

The two roles serve different people. A shopping agent serves a customer over a `StorefrontBackend`. A merchant agent serves an operator over a `MerchantBackend`, and every write it makes is a staged change that the host applies. When a project wants both, the scaffold produces two sibling modules, each holding its own backend, config, skills directory, and sessions. A single process may mount the pair, as `examples/retail/api/main.py` does.

If the user's request leaves the role open, the command asks for it before anything else, because the role selects which reference files are read. Step 1 then locates the reference. The current repo counts as the reference when `shopping-agent/core/shopping_agent/backend.py` exists in it. Failing that, Claude is told to use a local clone or to clone `https://github.com/anthropics/commerce-agents.git` under `/tmp`. It notes the tag or commit and reads the reference files before writing any code.

Step 2 is the interview. All twelve questions go out in one message, prefilled from the command's arguments and from the repo, with Claude stating what it inferred. Any question the user skips takes its default, and that default appears as an assumption when the plan is played back.